Compliance API access to claude.ai content is a Claude Enterprise capability; other organizations cannot use these endpoints. They let compliance reviewers retrieve and delete chat content, file uploads, projects and project attachments. The uses they support are eDiscovery (electronic discovery) exports, data loss prevention (DLP) enforcement and account-deletion responses. Their coverage stops at claude.ai chats, files and projects: transcripts of sessions in apps such as Cowork and Claude Code come from session transcript retrieval, a separate part of the Compliance API.